**Why a generated creator video arrives with unrequested music and captions**

A music bed under the voiceover and invented captions baked into the frames both spoil the authentic feel of a creator-style (UGC, user-generated content) clip, in the view of the QuickDesign skill's authors. They attribute these two effects to default behavior in Seedance 2.0's reference-to-video mode, known as R2V: the music is layered in automatically, and the hallucinated captions appear when the prompt includes quoted speech. The claim is documented in `no-music-no-subtitles.md`, a reference file of the QuickDesign skill in the GitHub repository anthropics/claude-plugins-community.